**Q: Our agent gets its tools from an MCP server that another team updates whenever they like. We never touch old messages. Any risk on Claude Sonnet 5.6?**

Yes, and leaving messages alone doesn't remove it. When you send a thinking block back to Claude Sonnet 5.6, the API runs a prefix check on everything before that block, and the tools are included along with the system prompt and earlier messages. If the server's tool list shifts partway through a conversation, the tools no longer match, and by default the request fails with a 400 error saying that the block is "bound to a different conversation".

Pin the MCP server's tool list before you switch models. That step applies whenever the server's list can change.